The Plugins API, which includes endpoints such as List Plugin Installation Settings (`GET /v1/organizations/plugins/{plugin_id}/installation_settings`), is available to Claude Enterprise organizations only. Two kinds of organization are explicitly excluded. Claude Platform organizations, also called Claude Console organizations, do not have access. Organizations with HIPAA readiness enabled do not have access either.